**I was going to bake `ANTHROPIC_ENVIRONMENT_KEY` into my sandbox image so the worker always has it. What does that key do in Claude Managed Agents, and is this fine?**

Don't put it in the image. `ANTHROPIC_ENVIRONMENT_KEY` is the environment service key for self-hosted sandboxes in Claude Managed Agents (beta). It authorizes two things: polling the work queue of your environment, and submitting results back to sessions.

A secrets manager is the place for it; sandbox images and environment files are both ruled out. If you suspect the key was exposed, rotate it right away by revoking it and generating a replacement. Revocation is checked on every request, so it applies from the worker's next call. Workers that use Managed Agents through a cloud platform authenticate with that platform's credentials instead of this key.